Taxonomic hierarchies, vector database retrieval and explicit edge-case handling are additional strategies for improving ticket routing with Claude in complex scenarios. A taxonomic hierarchy arranges intents in a tree with classifiers at every level. Vector database retrieval uses similarity search to fetch the most relevant examples for a ticket. Edge-case handling adds instructions or examples to the prompt for tickets that Claude might misclassify. All three go beyond standard prompt engineering techniques and guardrail implementation strategies.